The `errors` field in the Python model below shows how an optional list is written for structured outputs, the Claude Platform feature that makes a response follow a JSON schema. Its type, `list[APIError] | None`, accepts either a list of error objects or `None`, and `= None` sets the default. The containing Pydantic class can be passed as `output_format` to `client.messages.parse()` in the Anthropic Python SDK.

```python
from pydantic import BaseModel


class APIError(BaseModel):
    code: str
    detail: str


class APIResponse(BaseModel):
    status: str
    errors: list[APIError] | None = None
```